The `message_start` event opens a Claude API stream: it fires a single time, at the beginning, and holds the message metadata. Its counterpart `message_stop` also fires a single time, at the end, and signals that the message is complete. With the Python SDK, a loop over the stream can recognize both by comparing `event.type`.

```python
with client.messages.stream(
    model="claude-opus-5-6",
    max_tokens=64000,
    messages=[{"role": "user", "content": "Hello"}]
) as stream:
    for event in stream:
        if event.type == "message_start":
            print("message began")
        elif event.type == "message_stop":
            print("message complete")
```